**Shortest tools config for a look-but-don't-touch reviewer? Claude Managed Agents, Python SDK.**

Switch the whole built-in toolset off, then switch three tools back on by name. In the `agent_toolset_20260401` entry, `default_config` disables everything and `configs` re-enables `read`, `glob` and `grep`:

```python
tools=[{
    "type": "agent_toolset_20260401",
    "default_config": {"enabled": False, "permission_policy": {"type": "auto"}},
    "configs": [{"name": n, "enabled": True} for n in ("read", "glob", "grep")],
}]
```

Pass that list to `client.beta.agents.create(...)` when you define the reviewer (Managed Agents is in beta). The agent can then find, search and read files, and it has no other tool from the toolset. This matters in a multiagent session, where all agents share one container filesystem and the reviewer is working on the same files as the lead.